Routine work in Claude Code suits a smaller Claude model, while complex or ambiguous work calls for a larger one. Effort, which sets how much work Claude does per request, is best left at the model's default to begin with and then adjusted as a standing preference matched to the kind of work one does, rather than reset for each task. This advice comes from Lydia Hallie's July 7, 2026 claude.com article on choosing a model and effort level in Claude Code.